**Questions and Answers: How Attention Turns Calls Into Usable Output**

These answers draw on Anthropic's case study of Attention, a company whose AI agents automate sales administration using Claude Haiku, Sonnet and Opus (no versions are specified).

**Which parts of the product did Attention build itself?**
Attention built the agent architecture, the orchestration logic, the CRM (customer relationship management) integrations and a routing system that connects across 200+ integrations. Claude does the reasoning inside that structure.

**What are calls evaluated against?**
They are measured against strict qualification frameworks such as MEDDIC: Metrics, Economic Buyer, Decision Criteria, Decision Process, Identify Pain and Champion. The platform must do this without hallucinating details, and its advice has to be specific enough to act on.

**How do findings reach teams outside sales?**
Claude interprets the conversation and the platform routes the result, without depending on fixed keyword rules. A sentiment or keyword that signals churn risk, meaning the customer may be lost, triggers an alert to Customer Success. When a customer mentions a feature gap, that snippet is extracted and delivered to the product team's tracking system.

**Did win rates change?**
Attention's customers reported improvements of up to 40%. The case study ties this to coaching scores, CRM data and follow-up emails that teams trust enough to act on in live deals. Managers use coaching scores that are reliable, and reps send emails that are well calibrated.

**What changed for Attention's engineers?**
By their own account, they spent significantly less time on code for cleaning up AI outputs and more on new capabilities, because Claude was steerable and handled complex instructions well.